A bioinformatician at a biotech company has merged samples from several separate runs and wants a gene list that reflects all of them. For multi-batch data, the data preparation reference in the scvi-tools skill of Anthropic's Bio-Research plugin recommends selecting highly variable genes with the `seurat_v3` flavor and a `batch_key`, because this selects genes that are variable across batches. The `batch_key` argument names the batch column in her data, shown here as `"batch"`. The `layer="counts"` argument makes the selection use raw counts, which the reference stores beforehand with `adata.layers["counts"] = adata.X.copy()`. The call runs directly on the AnnData object `adata`.

```python
sc.pp.highly_variable_genes(
    adata,
    n_top_genes=2000,
    flavor="seurat_v3",
    batch_key="batch",  # Your batch column
    layer="counts"      # Use raw counts
)
```